Picture a catch-up job that lists restricted and banned Claude API user profiles, receives a response with zero profiles, and exits. It may have quit early, because empty responses, and ones with fewer profiles than `limit`, can come before the list is finished. The stopping test belongs on a different field: end the loop only once `next_page` comes back `null`.